# Troubleshooting: which content blocks belong in a browser use tool result?

**Applies to:** Claude's browser use tool (`browser_toolset_20260801`) in the Messages API, when your application builds `tool_result` blocks itself.

**Problem.** Your executor, the code that runs Claude's browser calls, formats all results the same way, and you need to know which ones are malformed.

**Check 1: the block types.** A member `tool_result` can hold just three kinds of content block: `text`, `image`, and `browser_state`. Remove anything else.

**Check 2: the shape for each member.**

| Member | Result content |
| --- | --- |
| `screenshot`, `zoom` | An `image` block is required |
| `new_tab`, `list_tabs`, `switch_tab`, `close_tab` | Exactly one `browser_state` block |
| All others | A `text` block |

The text is either the member's output or a brief acknowledgment such as `Clicked element ref_2.` If your formatter adds text or a screenshot to a `switch_tab` result, remove it, because the four tab-management members return their single `browser_state` block with nothing beside it.

**Check 3: the contents of `browser_state`.** A well-formed block can still carry hostile content. The tab titles and URLs it reports, along with the `url`, `path`, and `error` of each download, count as page-supplied data, and everything a page supplies is untrusted input.

**Related problem: a member is never called.** Of the 31 members that the toolset entry declares, four are disabled by default: `read_console`, `read_network`, `javascript_exec`, and `file_upload`. They appear only after you enable them. Keep the last two disabled unless you need them, for security reasons.